**Q: How can I tell how far along a long workflow run is in Claude Managed Agents?**

Watch its phase events on the session's event stream. In Claude Managed Agents (beta), a workflow is a program that an agent writes to run many agents, and it can split its work into phases. A phase is a stage of the run with a name.

A contract review, for instance, might have a phase called "Read the contracts" followed by one called "Reconcile the findings." The phase events are how you track a run like that as it moves through its stages. Phase names aren't a fixed list, because every workflow that the agent writes has phases and agents of its own.